A real-estate listing writer went live on Claude Opus 5.6 with the same thinking-depth setting it had used on its previous model. The developer assumed that identical settings would bring identical behavior, but response times and costs no longer match his spreadsheet.

The setting is effort, sent in the Messages API as `output_config.effort` (`outputConfig.effort` in Java and PHP, `OutputConfig.Effort` in C# and Go). An effort level doesn't mean the same amount of thinking on every Claude model, so a value tuned elsewhere can't be trusted after a switch.

The recommended step is to test several levels. Start Claude Opus 5.6 at `medium`, run the product's own tasks (here, a sample of real property descriptions), and repeat at other levels. Compare the results on quality, cost, and latency before picking one.